**Q: If one of our employees runs Claude Cowork on their laptop and something goes wrong, the employee is the one accountable, correct?**

Correct, in the model Anthropic Deputy CISO Jason Clinton sets out in his CISO's guide to agentic AI. He places that case at the human-credential end of the agentic identity spectrum, which covers an employee using a chat interface or a personal agent harness like Claude Cowork on their laptop. The person at the keyboard is accountable for the outcome, the same way they are accountable for anything else done with their credentials. Clinton distinguishes this from the ambiguous middle of the spectrum, where an agent carries a person's delegated identity into systems that person is not watching.